**Strict claim names in Zoom Cobrowse tokens**

Zoom Cobrowse token validation is strict, according to the Cobrowse SDK authorization reference in the partner-built Zoom plugin. The claims, meaning the named fields of the JWT payload, must use these exact names:

- `user_id` (not `user_identity`)
- `app_key`
- `role_type`
- `user_name`
- `iat`
- `exp`

The reference also advises against adding unrecognized custom claims unless Zoom docs explicitly support them for the SDK version in use.